Before lunch, a surveyor halts a job that is summarizing three hundred building inspection reports. She returns to a frozen counter and cannot tell whether the job is waiting, working or dead.

Her tool runs on Claude Managed Agents (beta), where the job is a dynamic workflow run and the halt was a `user.interrupt`. After an interrupt, each open run might pause or might keep running, and its events might not reveal which. A pause is not a safe parking spot either: the run's lifetime might keep passing, so a paused run can end with `timeout_error`.

The runs might be waiting for an explicit request to go on. The tool's Resume button should send a `user.message` such as:

```text
Continue your workflow runs.
```

If the session is `idle` with `budget_reached`, the budget has to be raised or removed before that message is accepted.